**When does a repository description need wrapping in Java?**

It depends on where the object is going. Handed straight to the session builder, a repository description for Claude Managed Agents needs no wrapper:

```java
SessionCreateParams.builder().addResource(repoParams);
```

Placed in a list of repositories for one session, it is wrapped first:

```java
var entry = SessionCreateParams.Resource.ofGitHubRepository(repoParams);
```

In both lines `repoParams` is a `BetaManagedAgentsGitHubRepositoryResourceParams` from the beta part of the Anthropic Java SDK. So the direct route is `.addResource(...)`, and the list route runs through `SessionCreateParams.Resource.ofGitHubRepository(...)`.